Minutes before a sales meeting, Lena asks Claude from Excel to update a PowerPoint chart with the latest figures and to add the same numbers to a Word summary. She flips to Word right away, sees nothing new, and starts retyping the numbers by hand.

Retyping is premature. When working across Microsoft 365 apps with the Claude for Excel, PowerPoint, Word, and Outlook add-ins, Claude works on open files in sequence, one after another. A change may be missing from the target file simply because Claude is still busy with an earlier action.

The step to take is to wait until Claude finishes its current action and only then check the target file, in Lena's case the Word document. If the numbers still aren't there, she may need to ask Claude to refresh or re-read the file. All three files must stay open with cross-app working turned on.